**Q: I'm new to this. I split my documents into small pieces for retrieval, but some pieces make no sense out of their surroundings. Is there a known fix?**

The Claude Cookbooks guide "Retrieval Augmented Generation with Contextual Embeddings" deals with that problem. In traditional retrieval-augmented generation (RAG), documents are typically split into smaller pieces, called chunks, so that retrieval is efficient. Chunking works well for many applications, but it can lead to problems when an individual chunk lacks sufficient context. The technique the guide teaches, Contextual Embeddings, solves this by adding relevant context to each chunk before the chunk is embedded. The guide lives in the `capabilities` directory of the GitHub repository anthropics/claude-cookbooks.